**`cmd | ant ...` and `ant ... < <(cmd)` are unreliable**

These two shell forms connect a command that is still running to the stdin of `ant`, Anthropic's CLI for the Claude API, and neither is a safe way to supply a request body. `ant` looks at stdin a single time and waits no more than 10 ms. If nothing has arrived when that time ends, it doesn't read stdin at all.

```sh
# unsafe: gen.py may not have written anything yet
python3 gen.py | ant beta:agents create
```